Security and engineering teams that want to know which flaws in their code an attacker would really use, and which attack paths to close before anything else, are the intended audience for a Claude-powered service from Rubrik. That service, labeled AI code security on the Claude Marketplace, is called Rubrik Code Guardian, and its stated job is surfacing the vulnerabilities attackers would actually exploit so the important ones get fixed first.